**Q: I have the Admin role on Claude Platform on AWS. Is that enough to enable the Compliance API, and what can I use afterward?**

The role is half of it. Turning on the Compliance API for Claude Platform on AWS happens in the Claude Console, and it takes both the Admin role and the `UpdateComplianceSettings` IAM action. If your AWS permissions don't include that action, get it granted first.

After the Compliance API is on, you can read its Activity Feed and use the Safety Cases API, both with AWS credentials. Keep in mind that the Safety Cases API is in beta.